For her startup's admin dashboard, a frontend developer named Mei is sketching a table of Claude models and needs to know which columns she can fill from the company's Terraform setup. The `anthropic_models` data source in the Anthropic Terraform provider returns a list called `items`, and each entry has ten read-only attributes.

Two identify the model: `id`, the unique model identifier, and `display_name`, a human-readable name suited to a table heading. `line` gives the model line. Three are datetimes: `created_at`, `deprecated_at` and `retires_at`. `model_lifecycle` holds the current stage, which is `active`, `deprecated` or `retired`. `max_input_tokens` and `max_tokens` give token limits. The last, `capabilities`, is an object that maps capability names to support details. Since all ten are read-only, Mei reads them from the data source and does not set them in configuration.